Claude can run `git clone`, `git fetch` and `git pull` over HTTPS in a Cowork task while `git push`, other uploads, Git LFS and `git@github.com:` SSH remotes fail, because Cowork treats `github.com` as a download-only host. Push from a terminal on your own computer. Choosing **Any website** for **Which sites to allow**, or **All domains** for an organization's **Domain allowlist**, removes the limit, and deployments using an organization's own model provider don't block uploads. The block shouldn't be your only safeguard for keeping data in the VM (virtual machine), since it's not a security boundary.